**Switching built-in Managed Agents tools on and off**

When you want to control which built-in tools a Managed Agents agent has, turning groups of them on or off, add an object to the agent's `tools` array and set its `type` to `"agent_toolset_20260401"`. Settings for an individual tool go in that object's `configs` array, which you may omit. This applies to the beta Create Agent call in the Claude API (`POST /v1/agents` with `anthropic-beta: managed-agents-2026-04-01`).

```json
{
  "tools": [
    {
      "type": "agent_toolset_20260401",
      "configs": [{"name": "write", "enabled": false}]
    }
  ]
}
```